**Q: We're trying to picture real uses here. Once Claude is hooked up through Tines 3B, what sort of work would our teams actually hand it?**

Tines 3B, the Claude-powered enterprise AI platform on the Claude Marketplace, lets teams connect Claude to the systems and data they already rely on. Its listing names three example tasks: investigating threats, processing requests and preparing reports. The list ends with "and more," so those three are examples and not the full range. The listing frames this as putting AI to work across the business, meaning across business systems, data and organizational knowledge.